**Can't a mobile game studio just work out in advance which ad will perform best and build that one?**

Anthropic's case study on Sett, a company that builds playable ads with Claude, says it cannot. Studios are unable to predict which ad creative will win, so the case study presents wide exploration as the only solution: testing dozens of concepts to find the few that drive performance. The difficulty is that high-quality playable ads, interactive mini-games that show a game's appeal in seconds, are slow and expensive to create. Producing a single one manually can take a month or more.